Copying a schema straight out of an OpenAPI spec and into a Claude API request skips a required step. A schema used for structured outputs, where Claude's reply follows the JSON schema in the request, must first be cleared of every keyword that JSON Schema doesn't define. Read through each property of the copied schema and strip such keywords before passing it in `output_config.format`. A typical one to look for in OpenAPI material is `nullable`.